**I own the Go service and my colleagues have Java and Ruby ones. What are the new client names after leaving Anthropic managed?**

In Go, `vertex.WithGoogleAuth()` takes the place of `googlecloud.NewClient()`. Here is the mapping for a move from Claude Models on Google Cloud (Anthropic managed) to Claude Models on Google Cloud (Google managed):

| SDK | Anthropic managed | Google managed |
| --- | --- | --- |
| Go | `googlecloud.NewClient()` | `vertex.WithGoogleAuth()` |
| Java | `GoogleCloudBackend` | `VertexBackend` |
| Ruby | `Anthropic::GoogleCloudClient` | `Anthropic::VertexClient` |
| C# | `AnthropicGoogleCloudClient` | `AnthropicVertexClient` |
| PHP | `Anthropic\GoogleCloud\Client` | `Anthropic\Vertex\Client` |
| Rust | `google_cloud::Client` | `vertex::Client` |

Each team should install the SDK package that provides the Google managed client first, then change the code that imports and creates the client.